**The `github_repository` session resource (Managed Agents, Ruby SDK)**

`github_repository` is a resource type that mounts a GitHub repository into a Claude Managed Agents session. It appears as an entry in the `resources:` array of `client.beta.sessions.create`. The entry gives the repository's `url`, the `mount_path` where it is mounted, and an `authorization_token`. In this example, `vault` holds the GitHub MCP credential.

```ruby
session = client.beta.sessions.create(
  agent: agent.id,
  environment_id: environment.id,
  async_tools: {type: "enabled"},
  vault_ids: [vault.id],
  resources: [
    {
      type: "github_repository",
      url: "https://github.com/org/repo",
      mount_path: "/workspace/repo",
      authorization_token: "ghp_your_github_token"
    }
  ]
)
```